**Thirty-two schools, 25 threads**

The first design for a school district's bus-routing assistant assigns one helper agent to each of 32 schools and keeps every helper around all semester. The developer reasons that only a few will be busy at any moment.

That reasoning fails in Claude Managed Agents (beta). Each subagent, an agent that the main agent delegates to, works in its own session thread, and a session holds at most 25 child threads at a time. Idle threads count the same as busy ones.

Two kinds of thread fall outside the count: advisor threads, and the threads of a workflow run, the background execution of an agent-written program that runs many agents. The 32-school pass can therefore be a workflow run, though the agent cannot send its threads follow-up messages. The `multiagent_20261001` type enables workflows by default; Amazon Bedrock lacks that type and advisor models.